**`status.draining.removal_started` is true on our external storage. Can we back out and reattach it to a workspace?**

You can't. In the Anthropic Terraform provider's `anthropic_beta_external_storage` data source, `status.draining.removal_started` is true once a delete has started removing the storage, and that removal can't be undone. From then on the storage can't be attached, and another delete finishes the removal.

This state can follow a delete that appeared to fail. The API refuses to delete storage that is in use, and a Terraform destroy then fails with the API's message while Terraform keeps the storage in its state. On `draining` storage, a refused delete can still start the irreversible removal, and running another destroy completes it.